**What does "zero trust" actually ask of internal services, and is there a roadmap for getting there?**

Zero trust architecture means that every request between services is authenticated and authorized as if it came from the internet, even when both services are internal. Anthropic recommends adopting it in "Preparing your security program for AI-accelerated offense," as part of limiting what an attacker can reach after gaining a foothold. The guidance points to two published resources for the rollout: CISA's Zero Trust Maturity Model and the NCSC's zero trust principles. According to Anthropic, both provide staged adoption paths.